**Options beyond Opus, Sonnet and Haiku**

Building a Claude agent that reasons between tool calls is not limited to the Opus, Sonnet and Haiku lines. Seven further IDs are given as supported in Anthropic's Claude Platform tutorial on thinking across tool calls: `claude-mythos-preview`, `claude-mythos-5`, `claude-fable-5`, `claude-mythos-5-1`, `claude-fable-5-1`, `claude-mythos-5-2` and `claude-fable-5-2`. Four of them belong to the Mythos family and the remaining three to the Fable family.